An agronomist who scripts in Python wants Claude to fetch soil readings for a field. She has started writing a long schema by hand to declare two floating-point coordinates, and it is more text than the function itself.

The Python Claude Agent SDK offers a shorter form for custom tools, the functions Claude can call. The input schema can be a dict mapping names to types, like `{"latitude": float}`, and the SDK converts it to JSON Schema for her. To explain a field, she wraps its type in `Annotated`, which gives the field a description Claude sees:

```python
from typing import Annotated, Any
from claude_agent_sdk import tool

@tool(
    "get_soil_reading",
    "Get the latest soil reading at a location",
    {
        "latitude": Annotated[float, "Latitude coordinate"],
        "longitude": Annotated[float, "Longitude coordinate"],
    },
)
async def get_soil_reading(args: dict[str, Any]) -> dict[str, Any]:
    return {"content": [{"type": "text", "text": "..."}]}
```

The dict form requires every key. For optional fields, enums, ranges or nested objects, the decorator also accepts a full JSON Schema dict.